**Field reference: what a Zoom Meeting SDK signature payload usually holds**

The Meeting SDK Signature Playbook, part of the partner-built Zoom plugin for Claude, describes a common pattern for the payload of a Zoom Meeting SDK signature. It says a developer will typically see fields like the ones below. The table pairs each field with the guidance or failure the playbook connects to it.

| Field | What the playbook connects to it |
|---|---|
| `sdkKey` | It is listed as a typical payload field. |
| `mn` | It holds the meeting number, and a wrong format is a common cause of "Invalid signature". |
| `role` | A signature made for role=1 when the user is joining, or vice versa, is a common cause of "Invalid signature". |
| `iat` | It should be kept reasonable, with clock skew taken into account. |
| `exp` | It should also be kept reasonable, and an expired value can produce "Invalid signature". |
| `tokenExp` | An expired value can produce "Invalid signature". |

One common cause of an invalid signature lies outside these fields, and that is signing with the wrong secret. For the time-related values `iat` and `exp`, the playbook gives its reason for the clock-skew advice in three words: "server time matters".

Other Zoom credentials are a separate matter. A REST API OAuth token or a Marketplace JWT app-type token is not a Meeting SDK signature. If a developer brings either one into the mix, the playbook has Claude pause and make that distinction clear.